**Printing a per-model report after a nightly job**

Siobhan's TypeScript agent cleans up a product catalog overnight using more than one model. She wants a log showing, for each model, the approximate dollars plus input, output and cache tokens.

The Claude Agent SDK puts this on each `result` message as `modelUsage`, a map keyed by model name. Looping over its entries prints the report:

```typescript
import { query } from "@anthropic-ai/claude-agent-sdk";

for await (const message of query({ prompt: "Summarize this project" })) {
  if (message.type !== "result") continue;

  for (const [modelName, usage] of Object.entries(message.modelUsage)) {
    console.log(`${modelName}: $${usage.costUSD.toFixed(4)}`);
    console.log(`  Input tokens: ${usage.inputTokens}`);
    console.log(`  Output tokens: ${usage.outputTokens}`);
    console.log(`  Cache read: ${usage.cacheReadInputTokens}`);
    console.log(`  Cache creation: ${usage.cacheCreationInputTokens}`);
  }
}
```

These entry fields are camelCase. `costUSD` is a client-side estimate that the SDK computes locally, and it can drift from actual charges, so Siobhan should not treat it as billing data. An unattended job also needs try/catch around the loop, since a single-shot `query()` throws after yielding an error result.